**Troubleshooting: an MCP App view in Claude opens, but the embedded site is missing and the console names `frame-src`**

*Symptom.* An MCP App served by a remote MCP server loads a website in an `<iframe>` inside its view (a view is one rendered instance of the app's UI in Claude). The view appears, but the site does not.

*Where to look.* Open the browser's developer console on the Claude page and match the message you find to its cause. If you are working in a Claude app, reach the console through the developer tools. Skip errors such as `Unrecognized Content-Security-Policy directive 'webrtc'.`, because Claude's own frames produce them.

*Cause.* A Content Security Policy error that names `frame-src` means that Claude did not allow the site's origin for this view. Your site receives no request in this case.

*Checks.* Go through all three:

1. The entry that declares the origin in `frameDomains` has an accepted form.
2. The `_meta` object is on the content item.
3. Claude allows origins for your kind of connector.

The third check depends on how the connector reaches Claude. A directory connector (one listed in the Connectors Directory) with a Verified listing loads a site only when the listing allows that origin. Claude blocks the origin for a Community listing and for a local server. A custom connector, which a user adds by URL, loads a site only after the user allows the origin in a conversation, and this is available to a limited set of organizations and not in every conversation. A server on your own machine that Claude reaches through a tunnel URL counts as a custom connector.